# The two beta headers of Claude Managed Agents

Claude Managed Agents is the part of Claude Platform where Anthropic runs the agent loop and provisions a container for each session, in which the agent's tools execute. The product is in beta, so its requests carry a beta header, a dated label sent in the `anthropic-beta` HTTP header that switches on a beta feature. Developers who use the Anthropic SDKs rarely type these labels, because the SDK attaches the required one automatically.

Two headers divide the product between them.

The first, `managed-agents-2026-04-01`, covers nearly everything: Agents, Environments, Sessions, Events, Session Resources, Session Threads, Outcomes, Multiagent, Vaults, Credentials and Deployments.

The second, `agent-memory-2026-07-22`, enables Memory Stores. On memory store endpoints it takes the place of `managed-agents-2026-04-01`; it is a replacement there and not an addition.

The SDK picks the header from the namespace that a call belongs to:

| SDK namespace | Header set automatically |
|---|---|
| `client.beta.agents.*` | `managed-agents-2026-04-01` |
| `client.beta.environments.*` | `managed-agents-2026-04-01` |
| `client.beta.sessions.*` | `managed-agents-2026-04-01` |
| `client.beta.vaults.*` | `managed-agents-2026-04-01` |
| `client.beta.deployments.*` | `managed-agents-2026-04-01` |
| `client.beta.deployment_runs.*` | `managed-agents-2026-04-01` |
| `client.beta.memory_stores.*` | `agent-memory-2026-07-22` |

A single program can therefore create an agent, start a session and work with a memory store without naming a header anywhere. The agent and session calls go out with `managed-agents-2026-04-01`, while the calls under `client.beta.memory_stores` go out with `agent-memory-2026-07-22`.